**My Claude Code mod blocks risky shell commands. If the check itself crashes, how do I make it block instead of letting the command through?**

Make it fail closed with a `.catch` error handler that answers in the hook's place. `on` returns a registration, and `.catch` attaches a handler to that one hook. In this JavaScript, `guard` is your hook function:

```javascript
on('tool.call', { tool: ['Bash', 'Monitor'] }, guard).catch(async ($, e, next) => {
  if (next.called) return next(e)
  return { deny: 'The command guard failed, so this command was not run: ' + next.error.kind }
})
```

`next.called` tells you whether `guard` had already called `next` when it failed. `next.error.kind` gives the reason the handler was asked, such as `'throw'` or `'timeout'`.